**Skills versus subagents**

Skills and subagents serve different needs in Anthropic's "Skills explained" guide (March 5, 2026). Skills are recommended for capabilities that any Claude instance can load and use; the guide compares them to training materials that make Claude better at specific tasks across all conversations. Subagents are recommended when a complete, self-contained agent should be designed for a specific purpose and handle a workflow independently. For these the comparison is to specialized employees, each with their own context and tool permissions.